An exact figure for how many tokens (the smallest units of a language model) a text takes on Claude cannot come from a characters-per-token estimate. The ratio depends on the model and the language, and Claude Mythos Preview and Claude 4.7 and later models use a newer tokenizer than earlier ones. For a precise number, use token counting with the model that will handle the text.